**Can Managed Agents use our existing model gateway?**

Yes, provided that you host the server yourself. A self-hosted Claude Managed Agents server can direct its model calls to your own gateway, and a cloud provider or the Claude API are the other possible targets. The hosted service has no equivalent. This optional, self-hosted-only capability is called choice of inference provider.